**More throughput for a growing subtitle service**

A film festival's subtitle-polishing service is close to its per-minute ceiling, and the developer wonders whom to email.

For Claude Models on Google Cloud (Anthropic managed), the Claude API that Anthropic runs behind a Google Cloud project, there's a form in the Claude Console:

1. Open the **Rate limits** page (`platform.claude.com/spending/rate-limits`) and click **Request higher limits** at the top right.
2. Fill in every field: models, peak tokens per minute, use case and reason, expected monthly spend, and **Contact email**, which takes one address.
3. Click **Send request**.

Anthropic Support reviews the request and replies to that address. An organization can send one request every 24 hours, so list all the needed models at once.

The form isn't available to organizations with HIPAA readiness, zero data retention (ZDR), or customer-managed encryption keys (CMEK). They contact their Anthropic account representative or sales.